Priya maintains a service that upgrades outdated dependencies in customers' code repositories. Most of her codebase has nothing to do with upgrades: it is a loop that calls the model, a dispatcher that executes tool requests, and scripts that start containers so commands run somewhere isolated.

Claude Managed Agents, currently in beta, supplies those layers. It provides both the harness and the infrastructure for running Claude as an autonomous agent, so a developer doesn't have to build an agent loop, a sandbox, a tool execution layer or a runtime. Inside the fully managed environment, Claude can read files, run commands, browse the web and run code securely.

To move over, Priya defines an agent (model, system prompt, tools, MCP servers and skills), configures an environment for where it runs, starts a session, and sends the upgrade request as a user event.